**Q: Once the matching turns up a break, what does the agent actually do with it?**

In the reconciliation use case of Anthropic's guide "The AI Investment Firm", a break is an item that fails to match after code compares positions, trades and cash. For each break, the agent takes three steps. First it checks how similar breaks were resolved in the past. Then it opens a case. Finally it drafts the follow-up. The guide keeps the operations team directing the agent's work, and it says the team works through the breaks that need judgment.